Trimming the combination stage takes two steps in a measured latency search, which weighs many speed changes to a Claude API workload on an eval. A combination is a set of changes switched on together, and a configuration is one model, effort and thinking setting. If the measuring budget cannot cover everything, changes are cut first, sparing those with the largest measured effects and any that moved the second wait (a wait tracked beside the chosen one). Configurations are cut afterward, keeping the best for each result: fastest at no more than today's cost, and fastest within the cost limit.